Priyanka runs onboarding at a logistics startup and has been tracking who was asked to join the company's Anthropic organization in a spreadsheet that she fills in by hand. The sheet has drifted, and she no longer trusts it.

The Claude API can give her the list directly. List Invites, part of the beta organization API, is a single `GET` request to `/v1/organizations/invites`, and it lists the organization's invites:

```bash
curl https://api.anthropic.com/v1/organizations/invites \
    -H 'anthropic-version: 2026-10-21' \
    -H "Authorization: Bearer $ANTHROPIC_API_KEY"
```

The invites arrive in the response's `data` array. No query parameter is required. A page holds 20 invites by default, so a larger organization should check the `has_more` boolean and request further pages before treating the list as complete.